Jonas maintains a script that renews developers' identity files in two steps, writing the certificate first and the private key a moment later. He worries about the gap in between, when the two files on disk don't belong together and someone's Claude Code session might read them.

Claude Code handles this half-written state for mutual TLS (mTLS) client files, the certificate and key located by `CLAUDE_CODE_CLIENT_CERT` and `CLAUDE_CODE_CLIENT_KEY`. If it re-reads while the rotation is still being written, for example finding a certificate and key that don't match each other, it keeps the previous pair. It tries reading again on the next failure. Re-reading after a connection-level error such as a connection reset or TLS handshake error applies from v2.1.232, so once the script has finished, a later qualifying failure brings in the complete new pair.